File access permissions and the output location are the two things to check when files from a Claude Cowork task aren't appearing where expected. First, the user confirms that Claude was granted the appropriate permissions to access files. Second, the user reviews the location that Claude specified for its output when it completed the task. Cowork is the Claude feature that carries out multi-step work such as creating documents, and this guidance covers the legacy setup with separate **Chat** and **Cowork** options.